Dmitri has a tunnel ID from the Claude API in his deployment config. His Go release tool should add a certificate to that tunnel and afterwards print which certificates the tunnel has, a job he currently does with pasted HTTP commands.

The beta service `client.Beta.Tunnels.Certificates` in the Anthropic Go SDK (anthropic-sdk-go) handles both steps. `New` sends POST /v1/tunnels/{tunnel_id}/certificates and returns the created `*anthropic.BetaTunnelCertificate`. `List` sends GET to that same path and returns `*pagination.PageCursor[anthropic.BetaTunnelCertificate]`, a cursor page of certificates. For both methods, the string argument after the context is the tunnel ID.

```go
// client is an existing SDK client
var params anthropic.BetaTunnelCertificateNewParams // fill in first
cert, err := client.Beta.Tunnels.Certificates.New(ctx, tunnelID, params)
page, err := client.Beta.Tunnels.Certificates.List(ctx, tunnelID, anthropic.BetaTunnelCertificateListParams{})
```